**A script failed to start, and the agent didn't pause. Bug?**

*Claude Managed Agents, async tools. I thought the agent always sleeps after kicking off scripts.*

This is expected. With async tools in Managed Agents (beta, header `managed-agents-2026-04-01`), two cases make the agent continue immediately: a script fails to start, or a response that starts scripts is cut off.

Otherwise, the agent waits after every response that does nothing but start scripts, and after every response that uses no tool. Three things end that wait: a script gives output, a script ends, or a message arrives. The wait can also end when one of the calls becomes an MCP Task.